**One spreadsheet's path through Claude's code execution tool**

Suppose a developer has a spreadsheet of sensor readings and wants Claude to clean it and write a corrected copy. Two parts of the Claude API take part: the code execution tool, which lets Claude run Bash commands and work with files, and the Files API, which moves files in and out.

The Files API serves both ends of the job. The developer uploads the spreadsheet through it so that Claude can analyze it, and later downloads through it whatever files code execution creates.

In between, the work happens on the server side, in a sandbox container. Everything processed inside that container counts as container data: the uploaded spreadsheet, the execution artifacts left by Claude's commands, and the outputs. Container data is retained for up to 30 days.

The corrected copy follows a different rule once code execution has created it in the Files API. It stays there until the developer deletes it, so the 30-day limit on container data does not remove it. Its contents are fetched with this endpoint, where `file_id` identifies the file:

```
GET /v1/files/{file_id}/content
```

Developers using an SDK call a method instead of the raw endpoint. In Python, TypeScript and Ruby the method is `client.files.download()`. From a terminal, the CLI command `ant files download` does the same.

The two lifetimes are therefore separate. An intermediate file that exists only inside the container is covered by the retention period of up to 30 days, while the corrected spreadsheet in the Files API remains until someone removes it.